When the witness in a diagonalization argument can only be described with ∀∃, the argument has moved one level up the hierarchy. A verifier finds this by writing the diagonalization out as a formula and counting how often the quantifiers alternate. The question to settle first, before diagonalizing against a class C by means of a property P, is whether certifying P is existential (∃) or universal (∀). In the verifier_patterns.md file of the math-olympiad plugin, this check is Pattern 35, "Count quantifiers before diagonalizing".